**`model_context_window_exceeded` for maximum output**

`model_context_window_exceeded` is a Claude Messages API stop reason that indicates the response filled the model's context window. It allows a developer to request the maximum possible tokens without first counting the input. Set a large `max_tokens`, send the request, and inspect `stop_reason` on the result. This Anthropic Python SDK example goes through `client.beta.messages.create`.

```python
response = client.beta.messages.create(
    model="claude-opus-5-6",
    messages=[{"role": "user", "content": prompt}],
    max_tokens=20000,
)

if response.stop_reason == "model_context_window_exceeded":
    print(f"Generated {response.usage.output_tokens} tokens (context limit reached)")
```